A parking garage operator's assistant produces JSON shift reports and calls a strict `raise_barrier` tool. Its code acts on whatever content comes back, and it gives up on any failed request. After moving to Claude Sonnet 5.6, it saves the odd broken report and abandons jobs on 429 and 529 errors.

For structured outputs and strict tool use on Claude Sonnet 5.6, start by moving to the latest version of the SDK. Then make the stop reason, the `stop_reason` field that says why a response ended, the first thing that the code inspects:

* Use a JSON output only when the stop reason is `end_turn`.
* Run tool calls only when it is `tool_use`.

The 429 and 529 errors should be retried. The API can return them while it compiles a JSON output schema.